**Briefing: what the TRES feedback skill sends**

`tres-request-skill-update` is the feedback skill of the TRES Finance plugin for Claude Code. It saves a user's feedback by calling the TRES MCP tool `save_ai_conversation_feedback` with six arguments: `headline`, `description`, `conversation`, `tags`, `agent_name` and `agent_email`.

**Identity.** The values of `agent_name` and `agent_email` are taken from git config. When git config is unavailable, the system username fills `agent_name` and `agent_email` stays empty.

**Scope of the excerpt.** The `conversation` argument is not the entire session history. The skill restricts it to the last 30 exchanges, where an exchange is a user and assistant pair, laid out as follows:

```
USER: <text, redacted>

ASSISTANT: <text, redacted>

TOOL_CALL: <tool_name>(arg1=value1, arg2=value2)
TOOL_RESULT: <one-line summary of the result>
```

Tool results appear as one-line summaries.

**Redaction.** Claude is told to run a redaction pass before any message goes into the excerpt:

| Found in a message | Treatment |
|---|---|
| `Bearer [A-Za-z0-9._\-]{20,}` | Replaced with `Bearer [REDACTED]` |
| Standalone 64-character hex string | Replaced with `[REDACTED_HEX]` |
| Path matching `/Users/<name>/` or `/home/<name>/` | Replaced with `/Users/[REDACTED]/` |
| Apparent BIP-39 mnemonic phrase (12–24 dictionary words) | Removed |

**Visibility.** Before the tool is called, the skill has Claude display the excerpt to the user along with the feedback preview. The stated purpose is to give the user informed visibility into what leaves their machine.